Only the latest few games matter to a chess-coaching app on Claude Mythos 5.2. When a session gets long, it summarizes the last ten turns and throws away everything before them. The developer worries that a partial summary is somehow invalid on the Claude API.

Mythos 5.2 uses preserved thinking, which checks every replayed `thinking` block against the `system` prompt, `tools` and messages that preceded it. The client-side shape that suits this check is simple compaction: one plain user message holding a summary, followed by the new user turn.

"Summarize the last N turns and drop the rest" qualifies as simple compaction. The summary need not cover the whole session. The condition is that nothing older than the summary is replayed verbatim. If the app also resent the student's opening exchange word for word, the scheme would no longer be simple compaction.